**Three flows, three reports, one set of links**

A team tuning three parts of a Claude app at once with `/claude-api hillclimb` (claude-api skill) ends up with a separate report in each flow directory under `.claude/hillclimb/`. To reach all of them from one place, the full viewer can write an `index.html` linking each child flow's report. The option that does this is `--index`, passed to `build-report.mjs` along with the parent directory.

```bash
bun shared/evals/report/build-report.mjs --index .claude/hillclimb/
```